**Q: We're replacing the SDK worker with a hand-rolled one. The loop is simple: see a custom tool event, run the tool, post the result. Am I missing a step?**

Yes, the permission check. In Claude Managed Agents self-hosted sandboxes (beta), a worker you write yourself should act on the permission outcome of each custom tool call. Your loop covers the event exchange, where the agent emits `agent.custom_tool_use` and waits for a matching `user.custom_tool_result`, but it runs every call without looking at that outcome.

The SDK worker, `EnvironmentWorker` in the Python, TypeScript and Go SDKs, acts on each call's permission outcome in certain SDK versions. Once you drop it, that handling becomes your code's responsibility, so build the same behavior into the replacement.